**Is the `tool_call` event a complete record of every tool Claude invokes on claude.ai?**

No. In Inference hooks (Claude Enterprise), `tool_call` fires before tool calls run when **Validate tool calls** is on, but it might omit some of claude.ai's own tools, such as those that:

- List, search for or suggest connectors, plugins or skills
- Suggest starting research or turning on web search
- Search for other tools
- Switch to a larger model
- End the chat
- Give Claude the user's local time
- Read the user's own past chats and saved memory

Those calls and their results remain in the conversation, so your AI security server receives them in the next `prompt` event, if one follows.